**I'm not a lawyer, I just deal with contracts now and then as part of my job. I assumed the Juro contracts connection for Claude was only for legal teams. Is that right?**

No, the intended audience is wider than legal teams. The Juro contracts listing in the Claude marketplace describes Juro's MCP server as being for "any business user who needs to work with contracts or their data." That wording sets no requirement about job title or department. The condition it names is a need to work with contracts or with the data about them, and for those users the server makes contract intelligence available directly from Claude.